Fitting Claude to a particular work environment, and making it more capable there, is the purpose Anthropic assigns to three mechanisms: plugins, skills and commands. The company named all three in April 2026 when describing the product that brings its agent to the desktop for non-developers, Claude Cowork.